**Runs for** is a setting under the **Steward** switch on the **Claude Ship** page of a Claude organization's settings, and it concerns which authors PR Steward works for. Check it when you turn on PR Steward for a bot. If its value is **Listed users only**, add the bot's login, such as `renovate[bot]`, to the listed users. This step requires the Owner role or the Claude Ship Admin permission.